**Q: I figured tax-lot and cost basis data always come through from Addepar, so the review can count on them. True?**

Not on every deployment. The portfolio-rebalance-review skill in Anthropic's Claude for Financial Advisors plugin says cost basis and lot-level fields are not confirmed to exist on every Addepar deployment. For tax-lot detail, Claude is told to pass a tax-lot value in `groupings` only if the live tool schema actually documents one.

When the schema doesn't support it, or the returned columns don't include cost basis, the skill requires Claude to say so explicitly rather than present fabricated lot data. That finding also feeds the review's "Completeness" gate.